**Q: I see `"amount": "500"` in a Claude Managed Agents session budget. Is that 500 tokens, the way `task_budget` counts?**

It's $5. Session budgets are dollar-denominated, with the amount in cents as an integer string. In the Python SDK:

```python
session = client.beta.sessions.create(
    agent=AGENT_ID,
    environment_id=ENVIRONMENT_ID,
    budget={
        "type": "limit",
        "max_list_cost": {"amount": "500", "currency": "USD"},
    },
)
```

This is a hard, platform-enforced cap on one session, priced at public list rates. At the cap the session goes `idle` with `stop_reason: budget_reached`. The request that crosses the cap still completes, so the total can land past it.

`task_budget` on the Messages API differs in unit, force and scope. It's denominated in tokens, it's advisory, and the model uses it to pace itself within one agentic loop.